**How does an MCP client actually launch a Rust server that's listed in the MCP Registry as a Cargo package?**

It runs the compiled binary by name. A Cargo package is a Rust crate published on crates.io, and the user installs it once with `cargo install <crate>`. That command places the compiled binary on PATH at `~/.cargo/bin`. From then on, Model Context Protocol (MCP) clients invoke the binary directly.

For a crate named `widget-mcp`, the one-time step is:

```bash
cargo install widget-mcp
```

Nothing is reinstalled on each launch. Running `cargo install` requires the Rust toolchain (`rustup`). Keep in mind that the MCP Registry is in preview, so breaking changes or data resets may occur before general availability.